**Q: I'm browsing Anthropic's financial-services repository on GitHub and found a skill called pptx-author inside the market-researcher plugin. What is it for?**

It makes a PowerPoint deck as a file. The skill, at `plugins/agent-plugins/market-researcher/skills/pptx-author/SKILL.md`, produces a .pptx on disk instead of driving a live PowerPoint document. Its intended setting is a headless run, meaning a managed-agent session (the skill calls this CMA mode) where no Office app is open. In that situation there is no live document to edit through the `mcp__office__powerpoint_*` tools, so the deck has to be delivered as a file artifact, and pptx-author gives Claude the instructions for producing one.